A developer adding an AI greeting to a museum kiosk app has the Java library installed and an API key in the environment. The next goal is the smallest possible round trip: say something to Claude and get a reply object back.

With the Anthropic Java SDK, this takes two steps. First, `MessageCreateParams.builder()` assembles the request. Then the finished parameters go to the messages service through `client.messages().create(params)`.

```java
AnthropicClient client = AnthropicOkHttpClient.fromEnv();

MessageCreateParams params = MessageCreateParams.builder()
    .maxTokens(1024L)
    .addUserMessage("Hello, Claude")
    .model(Model.CLAUDE_OPUS_5_6)
    .build();

Message message = client.messages().create(params);
```

In the builder chain, `maxTokens(1024L)` takes a long literal, `addUserMessage` supplies the user's text, and `model` picks the model through the constant `Model.CLAUDE_OPUS_5_6`. The call returns a `Message`, whose `content()` holds the content blocks that the kiosk can display.